**Turning on smart reports**

*Owner on Claude Enterprise. How do I activate smart reports?*

As an Owner or Primary Owner, do this:

1. Open Organization settings > Capabilities.
2. Find the Analytics section.
3. Switch on the "Smart reports" toggle, which starts out off.

That makes smart reports, Claude's analyses of how a team uses Claude and what it costs, available to your organization's admins who have analytics access. Some Claude Enterprise organizations can't use the feature at all: those with customer-managed encryption keys (CMEK), a HIPAA configuration, or a hybrid deployment that runs inference on their own cloud provider. With zero data retention for Claude Code, reports cover chat and Claude Cowork and leave Claude Code out.